# Decision guide: which filter narrows a Claude API usage report?

The beta endpoint `GET /v1/organizations/analytics/usage` returns token usage for an organization. It accepts an API key with the `read:analytics` scope or an Admin API key, and it answers organizations with HIPAA readiness enabled with a 400 error. A filter removes usage from the report, while a `group_by[]` dimension splits it into separate rows. Each filter below holds up to 100 items.

**Only certain models or product surfaces matter.** Use `models[]` or `products[]`. Leaving them out includes all models and all products. For a row per model, add `group_by[]=model`.

**The question is about service tier.** Use `service_tiers[]` with any of `batch`, `flex`, `flex_discount`, `priority`, `priority_on_demand` and `standard`. To compare tiers side by side, use `group_by[]=service_tier`.

**The question is about inference mode.** Use `speeds[]`, which takes `fast` or `standard`, or split the modes with `group_by[]=speed`. The word `standard` is valid in both `speeds[]` and `service_tiers[]`, so check that it sits in the intended parameter.

**The report is for an RBAC group.** Use `rbac_group_ids[]` with tagged IDs (`rbac_group_...`) or bare group UUIDs. Matching depends on the date of the usage: a row qualifies if the user was in any listed group on the UTC day the usage happened. Usage without group attribution is never matched.

**A parent organization wants some of its children.** Use `organization_ids[]` with organization UUIDs or `org_` IDs, and `group_by[]=organization_id` for per-organization rows. This filter needs an API key created at the parent organization level. An ID outside the parent's children matches nothing. Children with HIPAA readiness enabled are excluded from the report, and naming one produces a 400 error.